**Q: First time trying Resumable Messages. What goes in the opening request? Do I need to get a token from somewhere beforehand?**

No token is needed at the start. A resumption token is something the Claude API returns after it pauses a turn. The opening request needs the beta header `resumption-2026-10-08`, since Resumable Messages are in beta, and the field `"resumption": {"type": "enabled"}` without a token. In the Python SDK, the header goes in `betas`:

```python
import anthropic

client = anthropic.Anthropic()
messages = [{"role": "user", "content": "Write a 20,000-word guide to SQL indexes."}]

with client.beta.messages.stream(
    model="claude-opus-5-6",
    max_tokens=32768,
    messages=messages,
    resumption={"type": "enabled"},
    betas=["resumption-2026-10-08"],
) as stream:
    response = stream.get_final_message()

print(response.stop_details)
```

`stream.get_final_message()` returns the response, and its `stop_details` shows whether the turn paused with a token.